Devon is drafting a novel and asked Claude to review a chapter in which a character considers ending her life. A message about helplines appeared in the conversation, and he assumed Claude had decided that he personally was at risk.

What he saw was Claude's crisis support banner, which lists resources such as helplines or a safety plan tool. It may be shown when a conversation touches on topics that may relate to emotional distress, suicidal thoughts, or self-harm, and his chapter dealt with one of those. A separate detection system surfaces the banner; it does not come from Claude directly. The resources are there to make help easier to reach for anyone who wants it. Since the banner does not fit Devon's situation, he can dismiss it and keep working on his draft.